Having no organization in the Claude Console does not block a Max, Ultra, or Team subscriber from getting Claude Platform credit, since one can be set up at platform.claude.com or partway through the claim. An organization is needed because it is the destination of the credit: linking it to the Claude plan is how monthly API credits are claimed, and it receives them every month afterward.